**The `/tui fullscreen` command in Claude Code**

`/tui fullscreen` switches Claude Code to fullscreen rendering, the mode where you scroll with the mouse or PageUp inside Claude Code, and it saves that choice as a preference. The current conversation relaunches intact. Later sessions start in fullscreen as well, unless a fullscreen start fails.

```
/tui fullscreen
```

In screen reader mode, the command prints an explanation and does not switch, in any session other than an attached background session.